**Once I've read a skill with Anthropic's Terraform provider, which fields can I actually reference elsewhere in my configuration?**

The `anthropic_skill` data source in the `anthropics/anthropic` provider returns six read-only attributes, meaning values that the data source fills in and you don't set: `created_at`, `display_name`, `id`, `latest_version_id`, `source` and `updated_at`. Five of them are Strings, while `source` is a nested object with a `type` field. Between them they give the skill's identifier, its label, its newest version's ID, its origin, and when it was created and last updated. You reference them like any data source attribute:

```hcl
data "anthropic_skill" "example" {
  skill_id = var.skill_id
}

output "skill_label" {
  value = data.anthropic_skill.example.display_name
}
```